The eval loop in Anthropic's article "Don't let infrastructure slow down your agent build" begins when closed cases from a frozen copy of real data load into the test case schema beside the cases experts wrote. The evaluation harness takes the test cases and an agent config and starts trials in the agent runtime. The agent's tool calls go through the MCP gateway to the frozen copy. Transcripts are stored in the observability platform, experts review them there, and their new test cases and rule fixes go into the next run.